`env`, `oauth_exchange`, and `azure` are the choices for `inference.credentials.supplier`, which selects the model gateway credential on a self-hosted Claude Managed Agents server running with `inference.provider: gateway`. Each choice has required companions:

| Supplier | Credential | Also required |
| --- | --- | --- |
| `env` | One long-lived key | `inference.credentials.env.var` |
| `oauth_exchange` | Short-lived tokens | `inference.credentials.assertion.url`, `inference.credentials.assertion.auth.type` |
| `azure` | Microsoft Entra ID tokens issued to the server's own Azure identity | `inference.credentials.azure.scope` |